An irrigation-advice service for orchards has worked through most of its cost cutting on Claude: caching is healthy, a model and effort level are chosen, and the prompt is tuned. One ticket remains open, titled "try splitting the work across several models."

That ticket belongs last. In the eval-driven cost-reduction search order, Step 6 is the final step, and it admits multi-model topologies (designs that divide a task among models) only behind a task-shape preflight. The usual outcome is never. The preflight looks for a documented exception: an executor constrained to be cheap or non-Claude, a genuinely weak executor, or a visible, checkable artifact.

If one applies, the bar is the model×effort frontier measured in Step 2. The developer asks, "Does this beat what the effort dial gives for free?" A design that cannot beat it is not pursued.